**When does a tool use in Managed Agents produce no span from the Claude API?**

The Claude API skips the OpenTelemetry tool span in these Managed Agents cases:

- The tool runs in a self-hosted sandbox. The worker in the Anthropic SDK runs it and emits the span instead.
- The agent uses a multiagent tool or the advisor tool.
- The agent asks for a tool and is refused, either by the server under the `auto` permission policy or by your application in a `user.tool_confirmation` event.

The API also emits none for a tool that your application runs, such as a custom tool. If an SDK tool runner executes that tool, the runner emits the span.